# Design note: recording an agent's configuration at archive time

**Context.** An internal dashboard archives agents in Claude Managed Agents on Amazon Bedrock through the beta endpoint `POST /anthropic/v1/agents/{agent_id}/archive`. The reply contains the agent object, so the dashboard will keep a summary of the model, the MCP (Model Context Protocol) servers and the tools. The shapes below come from Anthropic's example response.

**Model.** The `model` field is an object, so four values are stored separately: `id` (for example `us.anthropic.claude-sonnet-5-5`), `effort` (itself an object such as `{"type": "low"}`), `inference_geo`, and `speed` (for example `"standard"`).

**MCP servers.** The example entry in `mcp_servers` has the type `aws_agentcore_gateway`, a `name`, and a `gateway_arn`:

```json
{
  "gateway_arn": "arn:aws:bedrock-agentcore:us-east-1:111122223333:gateway/example-gateway-a1b2c3d4e5",
  "name": "example-mcp",
  "type": "aws_agentcore_gateway"
}
```

**Tools.** The `tools` list in the example holds two entries, one of type `agent_toolset_20260401` and one of type `mcp_toolset`. Both have a `configs` list and a `default_config` object, and `default_config` contains `enabled` and a `permission_policy`. Only the MCP entry adds `mcp_server_name`:

```json
{
  "configs": [],
  "default_config": {
    "enabled": true,
    "permission_policy": {
      "type": "always_ask"
    }
  },
  "mcp_server_name": "example-mcp",
  "type": "mcp_toolset"
}
```

**Decision.** The dashboard shows one row per toolset, with its type, its `enabled` flag and its policy type. For an `mcp_toolset` row it matches `mcp_server_name` against the `name` of an entry in `mcp_servers` and displays that entry's `gateway_arn`. In the example, both sides read `example-mcp`.